**Who controls the conversation after delegation?**

With the Claude Agent SDK, control remains with the agent that delegated. An orchestrator hands work to a subagent, receives what the subagent produced, and carries on running the conversation itself. The mechanism for this delegation is the `Agent` tool. Contrast that with the OpenAI Agents SDK, where passing work along means passing ownership: the specialist assumes the conversation and the original agent's role ends. That transfer happens through a `transfer_to_specialist` tool, which is made available by configuring `handoffs=[specialist]`.